Model components deserve the same supply chain rigor as code dependencies, according to Anthropic's "Zero Trust for AI Agents" guide. That means tracking a model's provenance, the lineage of its training datasets and its fine-tuning parameters, which carries software composition analysis over to AI. The record that does this is the AI Bill of Material, or AI-BOM, which the guide says belongs inside existing supply chain security processes. OWASP offers one as a web tool, built as an extension of its CycloneDX ML-BOM.